# Troubleshooting Claude Code: "The GitHub App preflight failed transiently"

**Symptom.** You start a cloud session from a local repository in Claude Code, and the launch fails with a message like this:

```text
Could not upload repo bundle (<error>). The GitHub App preflight failed transiently (network or service hiccup) — retry in a moment to start from GitHub instead
```

**Cause.** Two steps failed in the same launch. Claude Code couldn't build or upload the bundle, which is the packaged copy of your repository. It also ran a preflight before the upload, a check of whether the cloud service can clone the repository from GitHub, and that check gave no definite answer. It ended in an error that a retry could clear, such as a network error, a timeout or a temporary server error. The opening part of the message describes the bundle failure, and the closing sentence describes the preflight.

**Fix.**

1. Wait a moment and run the same command again. When the GitHub check passes, Claude Code can start the session from a GitHub clone, and the failed upload stops blocking the launch.
2. If repeated attempts fail, read the start of the message, which names what stopped the upload. When you can fix that cause, do so, and the session can start from your local repository instead.

**Older versions.** Before v2.1.251, Claude Code closed this message with `Please set up GitHub on https://claude.ai/code`, even when the GitHub check had failed only transiently. Following setup advice can't clear a transient failure.